An on-call engineer at a weather service is building an alert table for Claude API beta errors. She has already covered credentials, encryption keys, Google Cloud projects and MCP servers, and she wonders which codes fall outside those groups.

The Claude API's Beta reference defines error details objects for six more codes, each held in the object's `error_code` field:

- `ip_not_in_allowed_range` in `BetaIPNotInAllowedRangeErrorDetails`
- `organization_not_enrolled_in_beta` in `BetaOrganizationNotEnrolledInBetaErrorDetails`
- `region_not_supported` in `BetaRegionNotSupportedErrorDetails`
- `remote_sessions_not_enabled` in `BetaRemoteSessionsNotEnabledErrorDetails`
- `request_body_timeout` in `BetaRequestBodyTimeoutErrorDetails`
- `storage_in_use` in `BetaStorageInUseErrorDetails`

Every one of these objects fixes `error_code` to its own string, so an exact comparison identifies the error. She adds six rows to the table, keyed on those strings, and assigns each row to the colleague who should be alerted.